**Q: I think I understand this, but let me check. If I give Claude Code Action a `prompt` in my workflow file, it just runs by itself and nobody has to type @claude anywhere. Is that right?**

Yes. Claude Code Action (`anthropics/claude-code-action@v1`), the GitHub action that runs Claude Code on pull requests and issues, picks its mode automatically from your configuration. When a `prompt` input is present, the action runs in automation mode, which its documentation also calls agent mode, and it executes immediately with no @claude mention required. Leave the `prompt` input out and the action runs in interactive mode instead, where it responds to @claude mentions. The presence or absence of `prompt` is what decides between the two modes.